Completion messages from async hooks in Claude Code can be seen by using `--verbose` or by viewing transcript mode; otherwise they are suppressed by default. Separately, a permission prompt for a hook that needs confirmation states where the hook came from: settings, a plugin, or a skill. Both behaviors were introduced in Claude Code version 2.1.75.